**How minimal can the base image for the Claude apps gateway be? Which shared libraries does the binary pull in?**

A C library is the one dynamic dependency. The `claude` binary that runs the Claude apps gateway needs glibc, or musl if you downloaded a `-musl` build, and it links dynamically to nothing else.

Match the download to the base image: the `linux-x64` and `linux-arm64` builds go with glibc, and the same names with `-musl` appended go with a musl-based image. Libraries aside, a very small image still needs a writable state directory, which you provide by pointing `CLAUDE_CONFIG_DIR` at a path such as `/tmp/.claude`.